**What happens when Claude looks up an ID that my data doesn't have?**

*I'm adapting Anthropic's Python inventory agent for the Claude API. If a lookup asks for a product that isn't in my dict, does it crash? Also, how are the results packaged?*

It doesn't crash, because the lookup uses a default value: an unknown ID yields the string "Not found", and that goes back as the result. The agent builds a `list[ToolResultBlockParam]` containing one entry for each `tool_use` block, matched to its call through `tool_use_id`. The full list then travels in one user message:

```python
results: list[ToolResultBlockParam] = [
    {
        "type": "tool_result",
        "tool_use_id": block.id,
        "content": RECORDS.get(str(block.input["id"]), "Not found"),
    }
    for block in response.content
    if block.type == "tool_use"
]
messages.append({"role": "user", "content": results})
```

`RECORDS` is the dict of product and supplier records.